**No error in bulk jobs doesn't prove the thinking was kept**

A team runs many saved Claude Fable 5.2 conversations in bulk after rewording the system prompt, and no prefix check errors appear. The same requests sent individually would have been rejected with a 400 error, since the thinking blocks in them follow content that changed. The silence comes from an exception: where `prefix_mismatch_behavior` is left unset on a batch item, a failure raises no error and the invalid blocks can be dropped by the API. The exception belongs to the Message Batches API.